**Two workarounds for keeping an async call alive across thread compaction**

I've thought of two tricks for message threads with threshold compaction (beta, Claude API). Trick A: start the new thread from the `compaction` block and paste the running async call's turns after it. Trick B: leave the old messages before the block in the create request. Which works?

*Answer:* Neither. With A, a thread started from the block keeps no record of running calls, so it can't accept the call's later results. B fails quietly: if the block has a summary, the API serves the request but doesn't store it as a thread, the response doesn't say so, and each continue request afterward returns a 404 error. Send the full conversation without `thread`, keeping the `compact_20260112` edit.